A developer who wants to contribute a new Claude Code plugin should not add it to the `anthropics/claude-code` repository, even though that repository has a plugins README. Under its Contributing heading, that README sends new plugins to a separate GitHub repository, the same one in which Anthropic's own plugins are developed. That repository is `anthropics/claude-plugins-official`, found at https://github.com/anthropics/claude-plugins-official.